**Q: hookify configure command: which tools does it get, and does it load anything first?**

The frontmatter of `plugins/hookify/commands/configure.md`, in Anthropic's anthropics/claude-plugins-official repository, names five tools:

```
allowed-tools: ["Glob", "Read", "Edit", "AskUserQuestion", "Skill"]
```

Most of them match a step in the command's workflow for enabling and disabling hookify rules. `Glob` finds the rule files, `Read` opens them, `AskUserQuestion` lets the user pick rules, and `Edit` changes the `enabled` value. Before any of those steps, the command tells Claude to load the `hookify:writing-rules` skill first so that it understands the rule format.